To let a new Claude Managed Agents session read and update notes kept from earlier sessions, pass a memory store (public beta, persistent text documents) when creating the session. In Python, with the default access level and no extra guidance:

```python
session = client.beta.sessions.create(
    agent=agent.id,
    environment_id=environment.id,
    resources=[
        {"type": "memory_store", "memory_store_id": store.id, "access": "read_write"}
    ],
)
```

Switching `access` to `"read_only"` restricts the agent's writes, and an optional `instructions` string adds guidance for this session. The call doing the work is `client.beta.sessions.create`, and creation is the only point at which a store can be attached.